# Questions and answers: what each MCP tool needs under the mcp-builder skill

The mcp-builder skill, from Anthropic's anthropics/skills GitHub repository, gives Claude per-tool instructions for MCP (Model Context Protocol) servers. A tool is one of the operations through which an LLM interacts with an external service. These answers come from the skill's Phase 2, Implementation.

**What goes into a tool's description?**
Three things are listed: a concise summary of the tool's functionality, parameter descriptions and the return type schema.

**How should a tool declare structured output?**
Where possible, it defines an `outputSchema`. Its responses use `structuredContent`, which the skill identifies as a feature of the TypeScript SDK. According to the skill, clients are helped in this way to understand and process tool outputs.

**Does structured data replace text in a response?**
No. With modern SDKs, a tool should return text content and structured data together.

**How are I/O, errors and long results handled?**
Async/await is the pattern for I/O operations. Error handling should be proper and its messages actionable. Pagination should be supported wherever it is applicable.

**Which annotations does a tool carry?**
The skill names four, and each takes the value true or false:

- `readOnlyHint`
- `destructiveHint`
- `idempotentHint`
- `openWorldHint`

These are set for each tool, alongside its schemas, description and implementation.